**Running a server's `pdf` skill on a file**

Say you added an MCP server to Claude Code under the name `docs`, it offers a skill called `pdf`, and you want that skill applied to `report.pdf`. At the prompt, enter `/docs:pdf report.pdf`. The command works because Claude Code, from v2.1.331, identifies each MCP skill by joining the server name and the skill name with a colon, which yields `docs:pdf` in this case. Connector and plugin servers carry an extra prefix, while the general form remains `<server>:<skill>`.